A costing clerk at a machine shop pulls three closed jobs for the same bracket. Their recorded hours are almost identical, and one matches the routing exactly. She is tempted to flag that one job as suspicious and trust the other two as real shop-floor history.

The `rfq-to-quote` skill in Anthropic's Claude for Manufacturing plugin handles this at step 6 of its request-for-quote chain. That step pulls cost history, comparables, routings and operation actuals through the `data-consolidate` skill and the plant's ERP, and it includes a backflush check. Claude is told to load `../data-consolidate/SKILL.md` for the step. The rule is that actuals agreeing within 1% are labelled `probable_standard`, "all of them, not the one that happens to equal the routing." Under that rule, if her three jobs agree within 1%, all three carry the label.